A contributor to the anthropics/claude-code repository tags Claude in a comment and starts wondering which permission rules apply to the reply. She has read that the Claude Code action picks one mode for these mentions, yet the workflow file names a different one, and she cannot tell which wins.

The workflow that answers `@claude` mentions in that repository is `claude.yml`. The repository's CLAUDE.md explains the order. For these mentions the Claude Code action sets `--permission-mode acceptEdits`. The workflow's own `claude_args` input contains `--permission-mode auto`, which comes after the action's setting and replaces it. The mention is therefore handled in auto permission mode, where, according to CLAUDE.md, a tool call that needs permission and is not covered by the allowed tools runs only if Claude Code's safety review passes it.